`/law-student:irac-practice` is a command in the law-student plugin of Anthropic's Claude for Legal repository. It grades an IRAC essay, IRAC being a standard format for organizing legal analysis, and it looks at four things: structure, issues, rules and analysis. A second command, `/law-student:legal-writing`, gives structural feedback on the student's writing. That command has a firm limit: it never rewrites the student's text.